Effort level and `tool_choice` are two Claude API settings that can be changed on models with preserved thinking while existing thinking blocks remain valid. The prompt cache is a different matter: a new `tool_choice` invalidates the messages cache, and a new effort level can invalidate cached content too. SDK naming varies, with `toolChoice` in Java and PHP and `ToolChoice` in C# and Go.